Will Inference hooks start enforcing again on their own after someone pauses them? They will not. If an Owner or Primary owner of a Claude Enterprise organization turns **Enforce verdicts** off, the AI security server stays uncontacted until that setting is turned back on by hand. The background test requests that can restore enforcement belong to automatic recovery, which responds only to a tripped circuit breaker.